Six steps take an application off Claude Models on Google Cloud (Google managed):

1. Complete account setup.
2. Give each calling identity `roles/claude.user`, and put the project and workspace ID in environment variables.
3. Install the SDK package with the new client.
4. Swap the import and the client.
5. Check model IDs and features.
6. Send a test request.

Workloads that rely on zero data retention (ZDR) call for a look at the data retention terms first, and production traffic calls for a look at rate limits. The result is an application running on Claude Models on Google Cloud (Anthropic managed).